**What a setup token can do on a Claude Enterprise MCP tunnel**

*An Owner handed me something called a setup token. What powers does it carry, and what happens to it afterward?*

It lets the setup component of the tunnel stack add, view, and revoke the certificate authorities (CAs) of one tunnel. A CA is what signs the server certificate that identifies your proxy to Anthropic.

The token is brief by design of its options: the Owner who creates it in claude.ai picks either 1 day or 7 days. When setup is finished, an Owner revokes it, and the running install carries on, because it doesn't need the token. A deployment that uses its own certificates never needs a setup token in the first place.